The head of a brand protection team is wary of letting a tool change her team's settings. She asks what she will be shown before anything gets saved.

In the ip-legal plugin of Anthropic's claude-for-legal repository, the `/ip-legal:customize` skill sets a fixed order of steps for Claude. It reads the config first. Next it shows a grouped map of the practice profile, with a one-line summary of each current value, and asks: "What would you like to adjust? Pick a section, or describe the change in your own words."

Once she picks something, Claude is told to show the current value, ask for the new value, explain what changes downstream, and confirm. Writing to the config comes after that confirmation. The skill closes with: "Done. Your next output will reflect the change. Anything else? You can run `/ip-legal:customize` anytime."